The cold-start-interview skill in the regulatory-legal plugin (anthropics/claude-for-legal) gives example wording for connecting a regulatory feed provider that is missing. In Claude Cowork, the path is Settings → Connectors → Add → [provider] → sign in. In Claude Code, the user adds the provider's MCP to the config or uses `/mcp`. Anyone who sets up a connector later re-runs the skill with its integration check:

```
/regulatory-legal:cold-start-interview --check-integrations
```